An operations lead inherits a TRES Finance account and cannot tell whether her predecessor ever picked a costing method. She asks Claude to run the numbers anyway.

The tres-cost-basis skill in the TRES Finance plugin for Claude Code tells Claude to fetch the current strategy first with `getCostBasisStrategyByDate`. If a valid `defaultStrategy` such as FIFO comes back, Claude names it and proceeds. If the query returns null or an error, Claude presents all available methods, asks her to choose, and saves the choice with this mutation:

```graphql
mutation UpdateCostBasisStrategyByDate(
  $defaultStrategy: CostBasisStrategy!,
  $strategyPeriods: [CBStrategyPeriodInput]!
) {
  updateCostBasisStrategyByDate(
    defaultStrategy: $defaultStrategy,
    strategyPeriods: $strategyPeriods
  ) {
    success
    message
  }
}
```

When she wants just a single default, `strategyPeriods`, the list of date-specific overrides, is sent as an empty array. Claude then continues to the operation she requested, typically triggering the calculation.